**Two SemVer loopholes: red flag?**

*Evaluating the Anthropic C# SDK for a long-lived project. Breaking changes allowed in minors. Does that mean compatibility is an afterthought?*

No. Backward compatibility in the Anthropic C# SDK, published on NuGet as `Anthropic`, is taken seriously so that developers can rely on a smooth upgrade experience. The package generally follows Semantic Versioning (SemVer), and the allowance for breaking changes in minor versions covers two specific cases:

1. Changes to library internals that are technically public but not intended or documented for external use.
2. Changes that aren't expected to impact the vast majority of users in practice.

For your evaluation, the practical questions are whether the project would depend on undocumented internals and whether its usage would be rare enough to fall under the second case.